**Microsoft 365 and iManage connectors in legal research**

Microsoft 365 and iManage are two connectors that support legal research in Claude Cowork. With Microsoft 365, the memo lands as a Word document in the house format and saves to SharePoint, so there is no chat reply to reformat. With iManage, Claude pulls prior memos on the same question from the matter workspace, which lets the answer build on what the team already knows.